During a gradual rollout, Olena runs two versions of her MCP server, and testers reporting bugs cannot say which version answered them. Her workaround has been to append a version string to the tool output.

The Model Context Protocol (MCP) specification 2026-07-28 has a dedicated place for this. Servers should include `io.modelcontextprotocol/serverInfo`, of type `Implementation`, in the `_meta` metadata of every result, unless specifically configured not to. It holds the server's name and version and lets the server identify itself without relying on prior connection state.

```json
{
  "jsonrpc": "2.0",
  "id": 2,
  "result": {
    "resultType": "complete",
    "_meta": {
      "io.modelcontextprotocol/serverInfo": {
        "name": "ExampleServer",
        "version": "1.0.0"
      }
    }
  }
}
```

The value is self-reported and not verified by the protocol. Olena's testers can use it for debugging, but clients should not rely on it for security decisions.